## Worked example: installing Claude Code on a Windows work laptop

Priya opens a Command Prompt in `C:\Windows\System32` and runs the Claude Code CMD install command, which downloads `install.cmd` with curl and saves it in the current folder. It stops with `curl: (23) client returned ERROR on write`, and no `Failed to ...` line follows. That pattern suggests she has no permission to write to the folder, which can also happen in `C:\`. She moves to her home folder and reruns the install command:

```batch
cd /d "%USERPROFILE%"
```

The second attempt prints `schannel: next InitializeSecurityContext failed`, a failed TLS handshake. She tries Windows PowerShell 5.1 and gets `Could not create SSL/TLS secure channel`, which signals the same kind of failure. For PowerShell 5.1, one fix is to enable TLS 1.2 and run the installer in that same window:

```powershell
[Net.ServicePointManager]::SecurityProtocol = [Net.SecurityProtocolType]::Tls12
irm https://claude.ai/install.ps1 | iex
```

Now the message is `Could not establish trust relationship for the SSL/TLS secure channel`. Her company's proxy inspects TLS traffic. The PowerShell installer downloads through .NET, and .NET validates TLS against the Windows certificate store, so she asks IT to add the proxy's CA certificate to that store. She runs `irm https://claude.ai/install.ps1 | iex` once more, and the install completes.

Typing `claude` then returns `claude : The term 'claude' is not recognized as the name of a cmdlet`. CMD would have said `'claude' is not recognized as an internal or external command`. Since this is a fresh install, she verifies and fixes her PATH. Had the error started right after a Claude Code update, she would have restored `claude.exe` from its backup.